Searching his company's warehouse for sales income, a business intelligence lead named Dev finds dozens of tables that could each be the right one. He wonders whether an AI agent should be taught to pick among them or whether the warehouse itself should change.

In Anthropic's agentic analytics stack, described in its June 3, 2026 article on self-service data analytics with Claude, the data foundations layer (models, transforms, tests, tables and their metadata) is aimed primarily at this ambiguity. If revenue, for example, resolves to one governed dataset instead of forty plausible candidates, the authors say the problem largely disappears before the agent ever has to search. The same layer holds the first defense against staleness, since the repo that defines the canonical models is the natural place to enforce that they stay current.